Every member of a hospital accounting team keeps open differences in a spreadsheet of their own design, and the manager cannot tell who owns what or how old anything is. The reconciliation skill in Anthropic's finance plugin offers an aging report template that gives each reconciling item one row with eight columns: Item #, Description, Amount, Date Originated, Age (Days), Category, Status and Owner.

```
| Item # | Description | Amount | Date Originated | Age (Days) | Category | Status | Owner |
|---|---|---|---|---|---|---|---|
| 1 | [Detail] | $X,XXX | [Date] | XX | [Type] | [Status] | [Name] |
```

With this layout the manager can read an item's age, its status and the named person responsible from a single line. Qualified financial professionals should still review the reconciliation before sign-off.